**`abuse_decision_received` in the example response**

`abuse_decision_received` is a Claude Compliance API activity type meaning that an external anti-abuse service reported a consequential decision about a sign-in or sign-up attempt. The example 200 response of `GET /v1/compliance/activities` contains one such activity with eight fields: `actor`, `decision`, `id`, `abuse_session_id`, `created_at`, `organization_id`, `organization_uuid` and `type`. In that example the value of `decision` is `"blocked"`.